**Q: I've seen a few short summaries of the MCP project roles, but where's the definitive version? I want to know how you move up and what happens if you go quiet for a while.**

Look at the Model Context Protocol Contributor Ladder. It is the canonical definition of each role in the project, and for every role it covers five things: requirements, responsibilities, privileges, the advancement process and the inactivity policy. Your two questions fall under the last two of those.

The governance overview gives only a conceptual picture of how the roles relate to governance, so use the Contributor Ladder for specifics. It also defines two roles outside the MCP Steering Group (the Maintainers, Core Maintainers and Lead Maintainers), namely Member and Community Moderator.